**Questions and answers on Anthropic's analysis tool for Claude.ai**

*What was the analysis tool?*
It was a feature built into Claude.ai that enabled Claude to write and run code. Anthropic said it allowed Claude to process data, conduct analysis and produce real-time insights.

*When did it appear, and which language did it run?*
Anthropic introduced it on October 24, 2024. The code it ran was JavaScript.

*Claude could already write code. What changed?*
Anthropic acknowledged that Claude could always write code. With the analysis tool, Claude could also run that code within Claude.ai. The company claimed the result was answers that are mathematically precise and reproducible in addition to being well-reasoned, and said the gain in accuracy built on Claude 3.5 Sonnet's coding and data skills.

*How did Anthropic suggest a marketer use it?*
A marketer could upload customer interactions covering the full funnel, and Anthropic said Claude would surface opportunities to improve conversions.

*What was the example for sales teams?*
They could upload global sales data, and Claude would provide performance analysis specific to each country, according to Anthropic.

*Was there an example for product managers?*
Yes. Anthropic said product managers could upload customer engagement data and Claude would help inform sprint planning and development priorities.

*What happened to the tool later?*
An update that Anthropic dated November 5, 2025 said it was being replaced by more powerful code execution capabilities.